**Tracer provider registration order (Anthropic C# SDK, OpenTelemetry)**

The tracer provider is the OpenTelemetry object that receives spans from the Anthropic C# SDK once it has added the SDK's source. Its registration has a timing rule: it must happen before the first SDK call that should be traced. In code, the `Build()` call sits above the Claude API request, as here, where `parameters` holds the request.

```csharp
using var tracerProvider = Sdk.CreateTracerProviderBuilder()
    .AddSource("com.anthropic.sdk.csharp*")
    .AddConsoleExporter()
    .Build();

AnthropicClient client = new();
var message = await client.Messages.Create(parameters);
```